**Q: I run an MCP server behind a proxy. Am I allowed to enforce my own cap on how many headers come in, and how big they are?**

Yes. Under SEP-2243 (created 2026-02-04, Final), which standardizes HTTP headers for the Model Context Protocol's Streamable HTTP transport, servers, intermediaries such as your proxy, and clients MAY independently impose limits suited to their deployment environment. Those limits can cover individual header size, total MCP header size or the number of custom headers. The SEP sets no values itself, so the choice is yours as operator. One expectation comes with it: servers SHOULD document any limits they impose. The SEP is kept as a historical record, so confirm the requirements against the current MCP specification.